Claude Tag follows a Bundle detach by telling the running sessions in the affected Slack channel or workspace that their access changed. A Bundle is a named set of access (connectors, repositories, plugins, credentials, domains) with optional instructions for Claude. The notice carries no guarantee that everything is withdrawn at once, because those sessions might still keep the detached Bundle's plugins and instructions. This applies to detaches made with the Claude Tag API, a beta offered to Claude Enterprise organizations only.